**I'm having Claude combine numbers from a couple of financial platforms into one memo. Is there a setting that improves how well it pulls everything together?**

Yes. Raise the effort level in Claude's model menu, next to the send button, or turn on thinking if your model has that toggle. Either one gives better synthesis when Claude combines data from multiple platforms, such as Daloopa and S&P Global, and leads to higher-quality document outputs like the Word memo itself.

This step is optional. Not every model offers a thinking toggle. The memo workflow with financial data connectors uses capabilities available to Claude Enterprise customers, and the connectors may require provider subscriptions or licenses.